**Why a former colleague's shared Claude conversation no longer opens**

Members of a Claude Team or Enterprise organization may rely on a conversation that a colleague shared with the organization, then lose access to it when that colleague is removed. This is how removal works on both plans: remaining members can no longer reach the removed user's chats. No exception exists for chat snapshots shared with the organization, which become inaccessible as well.